**Sessions on older devices that send no effort level**

On devices running a Claude Desktop release earlier than 4.16336.0, a third-party (3P) deployment may see sessions handle a Claude Sonnet 4.6 alias as Claude Sonnet 4, with no effort level sent. The cause is a dot in the version part of the model ID, as in `acme-claude-sonnet-4.6`. While any device is still on such a release, the ID to use in `inferenceModels`, the list of models in the picker, is the hyphenated form: `acme-claude-sonnet-4-6`.